**Q: Typing every student's name into an app at the start of the year is tedious. Does ClassDojo really let you skip that with a photo?**

It does. ClassDojo's photo-based roster import, powered by Claude, lets a teacher photograph a class roster, or even a whole school directory, in place of entering student information by hand. The feature makes sense of different data structures, and with school directories it matches and updates existing records. Anthropic's ClassDojo case study says roster setup that used to take 20-30 minutes now takes seconds, and that ClassDojo has seen teachers create a half-dozen full classes in under two minutes.